Lars started a landscaping business alone and is now hiring. On his Pro plan he had Claude make a mulch estimator in a chat, clicked "Publish," and printed the public link on flyers. Before upgrading to a Team plan, he wants to know whether those flyers will point to a dead page.

They won't. A Claude chat artifact published before the upgrade to Team keeps its working public link afterward, so Lars doesn't need to reprint or rebuild anything. He should avoid clicking "Unpublish" as a tidy-up step, because an unpublished artifact can't be published again. Team plans share chat artifacts differently: they use "Share & copy link," and people outside the organization can't open links made that way.